**Q: Re-ran the follow-up cell in the scheduled repo reviewer notebook. Now `prior_review_id_echoed=False`. Is resume broken?**

The resume worked, and this result is expected. The Claude Cookbook notebook (Claude Agent SDK, Python) pins its baseline to run 1: `prior_review_id_echoed` is true only when the reply's `previous_review_id` equals the first review's id. The follow-up prompt, however, asks the agent about the most recent review in the conversation. A repeated follow-up therefore reports `prior_review_id_echoed=False` and prints the `RESUME-LINK-BROKEN` marker, which flags a failed continuity check.

The companion script `scheduled_review.py`, which is the version meant for a scheduler, saves a new baseline after every run. Repeated follow-ups there keep the link intact.